**Q: I came across something called the clinical-trial-protocol-skill in Anthropic's healthcare repo. What does it do, and can I treat its output as a finished protocol?**

The clinical-trial-protocol-skill lives in the GitHub repository anthropics/healthcare, at `plugins/healthcare/skills/clinical-trial-protocol/SKILL.md`. It generates clinical trial protocols for medical devices or drugs. Its architecture is modular and waypoint-based: the work is split into separate steps, and each step's results are saved as files called waypoints.

Treat the output as a preliminary protocol only. The skill's README warns that it does not constitute official FDA or IRB determination or approval. The README also says generated protocols do not substitute for professional biostatistician review, FDA Pre-Submission meetings or legal review.